A language-tutoring app built on Claude checks Anthropic's access records against their signed hashes. Some events now arrive with an extra value starting `uprof_`, and the developer wonders whether it belongs in the hashed data and where.

It does belong there under leaf version `0x02` of the Access Transparency transparency log, a beta feature that eligible customers read through the Claude Compliance API. A leaf is the hashed form of an event: a version byte plus canonical JSON. Version `0x02` keeps the 11 required fields of version `0x01` and adds one optional field, `user_profile_id`, the ID of the user profile the accessed or preserved data was created under. When the event serves it as a string, the JSON has 12 keys, and sorting places the new key between `type` and `workspace_id`, as this fragment shows:

```
"type":"anthropic_access","user_profile_id":"uprof_01H7Z9W1CEpdPaGUP2rbg1XD","workspace_id":"wrkspc_01PaGUP2rbg1XDh7Z9W1CEpd"
```